**I was told that vault credentials only reach the first thread of a multiagent run and the other agents go without. Is that how it works?**

That's not the behavior. In a Claude Managed Agents (beta) multiagent session, the credentials from the vaults you pass in `vault_ids` at session creation apply to every thread.

What matters for an individual agent is its own definition: an agent that declares the matching MCP server authenticates with the vault's credential for it. MCP credentials are keyed by `mcp_server_url`. So if the vault holds a Slack token and two agents in the session each declare the server at that URL, both authenticate with the same stored token.